**What changed in Claude Code 2.1.348 for piped commands that auto mode blocks, and for `xargs`?**

Two permission improvements shipped in that version. The first concerns auto mode, one of Claude Code's permission modes. In the prompt that appears after auto mode blocks a command, commands containing pipes or `&&` can now be allowed for the whole session, where before they could be allowed only once.

The second applies to `claude -p` and to `dontAsk` mode. A permission rule may allow a program but not allow running it through `xargs`. In that situation, Claude now runs the program directly instead of giving up.